Tomasz knows that his company has stopped members from requesting a certain connector, yet his lookup returns `404` every time, as though he had mistyped the URL. His request carries a valid key and a version header, and nothing else.

The missing piece is the beta header. Every request to the Claude API's Get Connector Request Block endpoint, which retrieves the block on requests for one directory connector, must include it. Without it the endpoint returns `404`, exactly as if it did not exist.

```bash
curl https://api.anthropic.com/v1/organizations/connector_request_blocks/$DIRECTORY_CONNECTOR_ID \
    -H 'anthropic-version: 2026-10-21' \
    -H 'anthropic-beta: ce-connectors-2026-09-16' \
    -H "Authorization: Bearer $ANTHROPIC_API_KEY"
```

A connector that is not blocked also gives `404`. This beta Connectors API serves Claude Enterprise organizations only, excluding Claude Platform (Claude Console) organizations and those with HIPAA readiness enabled.